`state` is a random value, used once and limited to 2,048 characters, that a Claude Platform OAuth (beta) app includes in its pushed authorization request (PAR) and verifies on the callback. The same request carries the PKCE parameters: `code_challenge_method` set to `S256`, and `code_challenge`, the unpadded `BASE64URL(SHA256(code_verifier))` of a `code_verifier` with 43 to 128 characters. In Python:

```python
import base64, hashlib, secrets

state = secrets.token_urlsafe(32)
code_verifier = secrets.token_urlsafe(64)  # 86 characters
digest = hashlib.sha256(code_verifier.encode()).digest()
code_challenge = base64.urlsafe_b64encode(digest).rstrip(b"=").decode()
```